**Worked example: debugging with the Superpowers plugin**

Superpowers is listed in the Claude marketplace as a core skills library for Claude Code, spanning test-driven development, debugging, collaboration patterns and proven techniques. The listing presents it as a comprehensive skills framework that teaches Claude structured methodologies for developing software. This hypothetical example follows one of them, the four-phase systematic debugging methodology.

Suppose a developer finds that a function returns the wrong total for some inputs, and an immediate edit looks tempting. Superpowers does not start there, because its methodology requires the root cause to be investigated before any fix is made. The work moves through the phases in order:

1. **Root cause investigation** comes first. No fix to the function is made until the cause of the wrong total has been investigated.
2. **Pattern analysis** is the second phase.
3. **Hypothesis testing** is the third phase.
4. **Implementation** is the last phase, reached after the other three.

Now suppose that the first fix does not solve the problem, that a second attempt fails too, and that a third leaves the total still wrong. At this point a safeguard in the methodology applies: three failed fix attempts trigger an architectural review. In the example, the third failure is what turns attention from the single function to the architecture.